Trimming old tool results or compacting history in application code alters turns already sent, and Claude Sonnet 5.5 on the Claude API then loses the reasoning after the edit point or the request fails. The preserved-thinking check behind this looks at what the client submitted, and it accepts the shapes produced by the platform's own features. One accepted shape, compaction on demand, is in beta under `compact-2026-09-04`. These features are Claude Platform's server-side compaction and context management.